For regulated data that cannot leave a customer's environment, one plugin in the Claude marketplace lists a fully on-premises deployment. Its listing puts it this way: "The harness, the context, and query execution stay behind your firewall; only the answer crosses." The plugin is WisdomAI, and its listing presents on-premises operation as one case of a wider claim that it works across data platforms, sources and deployment environments.